Label blocking in Claude Enterprise is set up by Owners, who connect their Microsoft Entra tenant in Organization settings and pick which Microsoft Purview sensitivity labels to block. After that, Claude won't act on files and email carrying those labels in the Microsoft 365 connector or in Claude for Excel, PowerPoint, Word, and Outlook. Anthropic notes two limits: the feature depends on the labels Microsoft reports, and it doesn't cover all files or surfaces.